**We manage our MCP tunnel with Argo CD in one cluster and plain `kubectl apply` in another. How do we stop an install without Helm?**

For a Claude Enterprise MCP tunnel install under either tool, scale to zero and wait for the pods, omitting `helm uninstall`. On Argo CD, turn off automated sync before you begin.

```bash
kubectl -n mcp-tunnel scale deployment/mcp-tunnel --replicas=0
kubectl -n mcp-tunnel wait --for=delete pod --timeout=330s \
  -l app.kubernetes.io/instance=mcp-tunnel,app.kubernetes.io/component=gateway
```

Once the pods are gone, finish according to the tool. With Argo CD, delete this install's Application. With `kubectl apply`, Kustomize included, delete from the cluster the resources in this install's manifests. Run everything against the departing install's cluster context, substituting its install name if it differs from `mcp-tunnel`.